Compliance API enablement has an effect that applies to every organization and another that is specific to Claude Enterprise. The general effect is that activity recording starts. For Claude Enterprise organizations, enabling the Compliance API also starts transcript capture for local sessions. A local session is one that runs on a user's machine.